`has_more` is a boolean in the response of the Claude API's List Workspace Members endpoint (`GET /v1/organizations/workspaces/{workspace_id}/members`). It indicates whether more results exist in the requested page direction. The direction matters: the flag refers to the way the request was paging, forward with the `after_id` cursor or backward with the `before_id` cursor. A response containing `"has_more": true` means additional results remain that way.